Alongside `grant_required` and `authorization_check_unavailable`, `approval_required` is a further approval-related error from the Admin API request that attaches External Storage, meaning your customer-owned bucket, to a workspace. The first two codes concern Anthropic's approval for customer-owned storage itself. `approval_required` is tied to something else: getting Anthropic's approval to turn off Anthropic Human Review in Enterprise Frontier Safeguards, which is in beta.